A sports-stats chatbot primes Claude with team data shortly before each match. The developer has two open questions: whether those reply-less calls cost money, and how to tell that anything was stored.

These calls are cache pre-warming, Claude Messages API requests with `max_tokens: 0` that fill the prompt cache. If the prefix is not already cached, the request incurs a cache write charge, the same as any other request. Zero output tokens are billed. The response field `usage.cache_creation_input_tokens` confirms that a write occurred. In this excerpt from a sample response, 5120 tokens were written and none generated:

```json
"usage": {
  "input_tokens": 8,
  "cache_creation_input_tokens": 5120,
  "cache_read_input_tokens": 0,
  "output_tokens": 0
}
```